**My token estimate from the response body runs high**

*I approximate output tokens from the size of everything Claude returns. Since enabling citations on `search_result` blocks in the Messages API, the estimate looks inflated.*

Your estimate includes text that isn't counted. Each `search_result_location` citation has a `cited_text` field holding the full text of the block or blocks it points to, and that field is not counted toward output tokens. It can be sizeable, because whole blocks are returned: if a result is one long text block, each citation of it carries the entire text. Exclude `cited_text` values before estimating, so that the quoted passages stop distorting the figure.